**When I read my MCP App's UI resource, I expected the MIME type to be plain `text/html`. What should a correct `resources/read` reply contain?**

MCP Apps have their own MIME type, `text/html;profile=mcp-app`. A `resources/read` reply for a UI resource has a `contents` array, and its entry carries the `ui://` URI in `uri`, that MIME type in `mimeType`, and the UI's HTML in `text`. For the dice quickstart server, the reply begins like this, cut off after the opening tags:

```text
data: {"result":{"contents":[{"uri":"ui://quickstart/dice","mimeType":"text/html;profile=mcp-app","text":"<!DOCTYPE html>\n<html><head><meta charset=\"utf-8\"> ...
```

In the quickstart's JavaScript server, the type is set with the `RESOURCE_MIME_TYPE` constant imported from `@modelcontextprotocol/ext-apps/server`, part of the MCP Apps SDK.